One configuration file drives both the American and the Australian copies of a farm-equipment rental app. It lists the Claude model ID and the AWS region as unrelated settings, and a teammate wonders whether they can be edited separately.

On Amazon Bedrock's `bedrock-runtime` endpoint they are linked. A regional (CRIS) endpoint routes traffic through a specific geography, and it is chosen by a prefix on the model ID. The request must be sent to an AWS region that the prefix covers:

- A `us.` model ID, such as `us.anthropic.claude-opus-4-6-v1`, goes to a region such as `us-west-2`.
- An `au.` model ID goes to a region such as `ap-southeast-2`.

The config should therefore store prefix and region as a pair per deployment. Before adopting `au.`, the team also needs to confirm that its chosen model takes that prefix.